Ingrid wants to try one model ID that never appears in Claude Code's list of choices, and she is tired of typing it out at every launch. She also wants to keep the usual aliases such as `opus` and `sonnet` within reach.

`ANTHROPIC_CUSTOM_MODEL_OPTION` fits: this environment variable adds exactly one custom entry to the `/model` picker and leaves the built-in aliases in place, which suits testing IDs that aren't listed by default.

```bash
export ANTHROPIC_CUSTOM_MODEL_OPTION="my-gateway/claude-opus-5-5"
```

Her entry shows up below the built-in ones, and any `modelPicker` rows she appends come after it. Should Ingrid later need several models, arranged and labeled her own way, the `modelPicker` setting is the right tool. If `availableModels` is set, the custom ID must be in that allowlist too.